Proof of a workload's identity can originate entirely on your side of the connection to the Claude API. Your existing identity provider, such as a SPIRE deployment or Okta, issues a token that stays valid only briefly, and the workload uses it to authenticate. On the Anthropic side, you register that provider as a federation issuer and write a federation rule that says which identities match. Claude Platform names this arrangement Workload Identity Federation (WIF).